**I thought attestations in Security posture were the output of Anthropic's scans, and only relevant for the manual items. Have I got that right?**

Both parts need correcting. In claude.ai Security posture, an attestation is a statement that a person records about how the organization stands on a control (one recommended setting or practice). It comes from a human and is not the outcome of any check.

Attestations also aren't limited to manual controls. Most controls can carry one, and that includes automatic controls such as `sso_enabled`, which are normally judged by comparing the current value with the recommended value. The check's result doesn't restrict this: someone can attest to an automatic control whether its check is passing or failing.